**My hits already carry a URL. Can I leave `title` out of the search result I send to Claude?**

No. On the Claude API, `title` is required even when the URL looks self-explanatory. A `search_result` content block packages one item of your own retrieved content, and it has four mandatory fields: `type` (always the string `"search_result"`), `source` (a string), `title` (a string) and `content` (an array of text blocks). A complete minimal block looks like this:

```json
{
  "type": "search_result",
  "source": "https://example.com/article",
  "title": "Article Title",
  "content": [
    {"type": "text", "text": "The passage your retriever found."}
  ]
}
```

If you want Claude to cite the block, also add the optional `"citations": {"enabled": true}`, since citations start out disabled.